A developer at a travel company is moving a trip-planning assistant from Claude Fable 5.1 to Claude Fable 5.2. Under the chat box sits a small notice that tells travelers how recent the assistant's built-in knowledge is, and she assumes that the higher version number means the date must change.

The date she needs is the knowledge cutoff, the point up to which a Claude model's training data runs. Claude Fable 5.2 and Claude Fable 5.1 were both trained on data up until June 2026, so the notice can keep saying June 2026 after the switch. Its warning should stay as well. Neither Claude Fable 5.1 nor Claude Fable 5.2 can be counted on to know events or information from after June 2026, and a question about a festival announced later may get an inaccurate answer from either model.